**I edited a tool description in commerce-agents. Anything else to update, and how do I verify my work?**

Yes, `system.md` has to be re-derived. In the anthropics/commerce-agents repository, that file is the derived one kept in each role's `managed-agents/` manifest directory. A change to prompt text, a tool description, a skill or a fence notice requires re-deriving it, and `scripts/check.py` compares them. The repository's CLAUDE.md gives these verification commands:

```bash
ruff check . && ruff format --check . && pytest && python scripts/check.py
python scripts/verify_all.py          # adds deploy dry runs and web builds
```

The first line runs ruff's lint and format checks, the pytest suites and the check script. The second, `scripts/verify_all.py`, adds deploy dry runs and web builds.